**Worked Example: Taking a Zoom Meeting Feature to Four Native Clients**

Suppose a team is embedding the same Zoom meeting feature in four native clients, one each for Android, iOS, macOS and Unreal. It follows the "Native Meeting SDK Multi-Platform Delivery" use case from the partner-built Zoom plugin for Claude, which is part of the anthropics/knowledge-work-plugins repository on GitHub.

The use case gives the team a skill chain, an ordered list of the plugin's skills:

```
1. meeting-sdk
2. meeting-sdk/android
3. meeting-sdk/ios
4. meeting-sdk/macos
5. meeting-sdk/unreal
6. oauth
```

The general meeting-sdk skill leads, one skill per platform follows, and oauth closes the chain.

Midway through the project, joining and starting a meeting with the default UI has been validated on Android, iOS and macOS, but not yet on Unreal. The iOS developers want to begin custom interface features. Under the flow they wait, because platform-specific custom UI is added only after baseline parity, and Unreal has not yet passed the default UI join/start baseline.

As release approaches, the team updates its version matrix and runs upgrade checks four times, once for each platform. The flow requires these checks before release.

Finally, imagine that a developer notices a wrapper doc saying one thing while an API reference says another. The last step of the flow covers this case: the team tracks contradictions between wrapper docs, package artifacts, and API references, so the mismatch is added to that record.